Ibrahim, a platform administrator, set up a rule so that his team's agent couldn't change the `.env` file. Tests with ordinary file edits were refused as expected. A week later the file had new contents, and the session showed that Claude had written it with a shell command.

His rule is a hook in the Claude Agent SDK, a callback that runs on an agent event, registered like this in Python:

```python
"PreToolUse": [HookMatcher(matcher="Write|Edit", hooks=[protect_env_files])]
```

The matcher is the pattern tested against the tool name, and `Write|Edit` limits the hook to the Write and Edit tools. When Claude writes `.env` with a Bash command, `protect_env_files` never runs. To block Bash writes to a file, Ibrahim uses the sandbox configuration, which exists for both the Python and TypeScript SDKs and applies where the sandbox runs.